# Meeting minutes: finding a home for a Claude Mythos 5.2 agent

**Topic.** The data-pipeline agent calls Claude Mythos 5.2 through the Messages API. The team wants progress updates, the short notes that Claude writes between tool calls, shown as a status line. The feature is in beta, and model coverage depends on the platform.

**1. Claude Platform on AWS.** Tomas proposed it first. Its list for this beta contains Claude Fable 5.2, Claude Fable 5.1, Claude Fable 5, Claude Opus 5.6, Claude Opus 5.5, Claude Sonnet 5.6 and Claude Sonnet 5.5. Neither Claude Mythos 5.2 nor Claude Mythos 5.1 appears, so the proposal was dropped.

**2. Bedrock.** Lena pointed out that the name covers two variants. Amazon Bedrock lists five models, and Claude Mythos 5.2 is not one of them. Amazon Bedrock (bedrock-runtime) lists nine, including it. Microsoft Foundry splits the same way, with three models when hosted on Azure and nine when hosted on Anthropic.

**3. Shortlist.** These platforms carry all nine models:

- Claude API
- Amazon Bedrock (bedrock-runtime)
- Microsoft Foundry (hosted on Anthropic)
- Claude Models on Google Cloud, both Anthropic managed and Google managed

The nine are the seven named in item 1 plus Claude Mythos 5.2 and Claude Mythos 5.1.

**Decision.** Use Amazon Bedrock (bedrock-runtime).

**Action for Tomas.** The beta `thinking-display-updates-2026-08-18` is required on every request. It is a beta header, but on bedrock-runtime it travels in the request body, inside the `anthropic_beta` array:

```json
{
  "anthropic_beta": ["thinking-display-updates-2026-08-18"],
  "thinking": {"type": "adaptive", "display": "updates"}
}
```

Tomas will merge these two fields into the agent's existing request body.